**From writing everything to writing one exchange: usage with four Claude breakpoints**

The opening request of a document assistant has no cache hits, so it writes its tools, instructions, RAG documents and conversation history and reads 0 tokens. Next the user sends one more message, and the app moves the fourth breakpoint onto it. Now just two items are written, that message and the assistant turn before it, while everything cached earlier is read back. In Claude Messages API prompt caching with four `cache_control` breakpoints, the writes are reported as `cache_creation_input_tokens` and the reads as `cache_read_input_tokens`.